**Q: Reviewing a nightly server job that runs Anthropic's `ant` CLI with Workload Identity Federation. Its federation rule needs a workspace ID, and the author only sets `ANTHROPIC_WORKSPACE_ID`. Approve it?**

Not yet. Workload Identity Federation is how non-interactive workloads such as servers, containers and CI authenticate, and with `ant` that variable isn't enough on its own. When no profile is in use, `ant` doesn't pass `ANTHROPIC_WORKSPACE_ID` into the federation exchange, so the rule never receives the workspace ID.

Ask for two changes: a federation profile (a named set of `ant` settings) with `workspace_id` set, and `ANTHROPIC_PROFILE` set to that profile's name. For an existing federation profile called `nightly`:

```sh
ant profile set workspace_id wrkspc_01... --profile nightly
ANTHROPIC_PROFILE=nightly ant models list
```

`ant profile set` edits existing profiles only, so `nightly` has to exist first.